**One-time passwords and bank confirmations when paying for Claude**

While buying Claude from Anthropic, a customer may be asked to type in a one-time password delivered to a registered mobile device. Another possibility is a request to approve the transaction in the bank's app or on its website. Leaving that step unfinished can contribute to a card decline. These prompts belong to 3D Secure (3DS) verification, which matters only for transactions that require it.